Progress updates, which send new output from a background call before it finishes, are absent from Anthropic's Python async tool loop tutorial for the Claude Messages API. Adding them takes two changes. The code that waits for and collects results deals only with finished calls, so it must learn to handle new output. The helper that adds results to `messages` must tell a call's first running result from a progress update, and `status` is no help because both carry the same value. Whenever that helper skips an update, it keeps the output, and no request is sent.